# Design note: an overnight Claude Code run

**Problem.** We want Claude Code to work on a task through `claude -p` while nobody is watching. In a supervised session, a missing piece of context is noticed within a message or two. Overnight, no one supplies it, and the whole run can be built on a wrong assumption.

**Definition of done.** The run needs a target: a goal condition, a spec file, or a failing test to turn green. We chose the failing test.

**Self-checking.** It must also be able to verify its own work, through the test suite, a `Stop` hook or a review step. We use the test suite.

**Reach.** The available limits are permission rules, `dontAsk`, a container or VM, a worktree (the run's own checkout), and the one branch it may push to. We combine a container with a single branch.

**Cap.** `--max-turns` or `--max-budget-usd` works with `-p`, and a spend limit is another option. We set `--max-turns`.

**Permission mode.** We compared two options.

- *`--permission-mode dontAsk` with `--allowedTools`.* The tool list is pre-approved, and most other calls that would have prompted are refused.
- *`--permission-mode auto`.* Auto mode lets commands run without individual approval, and it works with `-p` when this flag is passed. In a non-interactive run, a block from its classifier denies that single action and Claude continues. Repeated blocks do not pause the run as they would in a terminal, so anyone relying on it should first check how its thresholds apply to non-interactive runs.

**Decision.** We use `dontAsk`, because we can list this task's tools in advance.